**Timeline of a late-January /tax-prep run**

This sequence follows the instructions of the tax-prep skill in Anthropic's small-business plugin (anthropics/knowledge-work-plugins) for a US owner who types `/tax-prep` in late January with no `--mode` argument and has a ledger and Expensify connected.

**First, the mode is confirmed.** Step 0 calls for one line naming the inferred mode, with room for the owner to change it: "It's late January, so I'll prepare both the Q4 estimate and your 1099 list. Want something different?" No discovery interview follows, since typing the command already showed what the owner wants.

**Next, each month is checked before any close is run.** A month counts as closed when it is reconciled, has no open flagged items and has a packet produced. Such a month is only verified: the reconciliation must still stand, and nothing may have been posted after the close. A month the owner finished last week does not get the full close again. Open months go through the `month-end-prep` skill, whose Step 6 sign-off gate holds. If the period is a mix, only the open months are closed and the rest are verified.

**Then 1099 prep runs.** With both modes active it precedes the estimate, because its action items carry the earliest deadline.

**After that comes the quarterly estimate.** Claude is told to state its origin. The skill's sample sentence, written for a mid-year close, is "This estimate is built on closed books through June 30, not the raw register."

**Beside the estimate goes the Expensify figure.** Read-only access provides the count and total of expenses lacking a receipt. The skill reasons that the accountant will ask first about an unsubstantiated deduction, which costs less to find now than in April.